**I've shipped B2B software for years and always figured heavy daily usage was as sticky as a product gets. Is that the strongest lock-in in Anthropic's Founder's Playbook too?**

It isn't. "The Founder's Playbook: Building an AI-Native Startup" reserves the label "the deepest form of lock-in" for letting customers build on top of your product rather than just use it. Time spent in daily operations does embed a product more deeply, according to the guide, but the deepest level comes when customers are constructing things of their own on it.

The Playbook's Scale stage chapter names three tools that make this possible: APIs, webhooks and SDKs. It says Claude Code can build all three.